**The test matrix for Claude Skills**

The test matrix in Anthropic's guide to creating Skills covers three scenarios to try before deploying a skill, a set of custom instructions for Claude. Normal operations are typical requests the skill should handle perfectly. Edge cases are incomplete or unusual inputs, where the skill should either produce degraded but useful output or explain what is needed to proceed. Out-of-scope requests seem related but should leave the skill dormant: an NDA review skill, for example, should not trigger on "review this employment agreement" or "analyze this lease."